An app name, a slash, a version number and the app's URL in parentheses form the identifier that an integration should send with its requests for Claude usage and cost data. Its purpose is to help Anthropic understand usage patterns. For software built on the beta Usage and Cost Analytics API, this identifier travels in the User-Agent header, following the pattern `User-Agent: YourApp/1.0.0 (https://yourapp.com)`.